**Workflows and connectors in an SSH session**

Workflows and connectors are two reasons to keep Claude Desktop connected while an SSH session task runs Claude Code on a remote machine. A new workflow can fail if the task starts it while Desktop is disconnected. Connector calls usually go through Desktop, so they can fail in the same situation. If the task will start a workflow or call a connector, leave Desktop connected to the remote machine.